**How to Slow Down or Block an Anthropic Crawler with robots.txt**

Anthropic's web robots read a site's robots.txt file, where the owner sets rules for crawlers. The steps below use ClaudeBot, the robot that collects content which could contribute to training Anthropic's models, as the example.

**Step 1: Decide whether to limit or block.** Anthropic aims for crawling that is neither intrusive nor disruptive. It is thoughtful about how quickly it crawls the same domains, and it respects Crawl-delay where appropriate. If your concern is the amount of crawling activity, a limit may serve you without a full block.

**Step 2a: Limit activity.** Crawl-delay is a non-standard extension to robots.txt that Anthropic supports. Name the bot on one line and set the delay on the next:

```
User-agent: ClaudeBot
Crawl-delay: 1
```

**Step 2b: Block the whole site.** To keep a bot away from the entire website, put this rule in the robots.txt file in your top-level directory:

```
User-agent: ClaudeBot
Disallow: /
```

**Step 3: Repeat a block on each subdomain.** Add the blocking rule for every subdomain that you wish to opt out. If you want to opt out both `www.example.com` and `blog.example.com`, each one needs the rule.

**Step 4: Sign up for updates.** The Claude Help Center article on Anthropic's web crawling links to a form. Completing it gets you notified of substantial changes to that article.